**Q: I'm planning a trip through a few countries and I hate comparing data plans by hand. If I add the Saily plugin to Claude, what can it actually do for me?**

The plugin is the Saily MCP server, where MCP stands for Model Context Protocol, a way of connecting AI agents to outside tools. It gives an agent three abilities with Saily's eSIM store. The agent can browse eSIM (digital SIM) data plans by country, it can compare their prices and data allowances, and it can help you purchase an eSIM. For your trip, that means looking up plans for each destination and weighing cost against how much data each includes. Saily's travel plans cover 190+ countries.